Before you verify a cloud account link, decide whether the account serves your own team or people outside your business. That distinction can determine which access levels work, because some of them require an account declared for internal purposes. A correction afterward has to go through Anthropic support. For AWS accounts and Google Cloud projects, Anthropic's Verification Portal can collect this decision during linking by asking you to select **Internal use** or **Customer use**.